**Decision guide: retry, wait, or fix after a failed Claude Code routine fire**

When a call to the experimental endpoint `POST https://api.anthropic.com/v1/claude_code/routines/{routine_id}/fire` fails to start a Claude Code routine (a saved prompt with repositories and connectors), the HTTP status decides the next move.

**Is it 400 `invalid_request_error`? Fix something first.** Resending the same request changes nothing while the cause remains. Add or correct the `anthropic-version` header if it is missing or unsupported (every version from `2023-06-01` on is accepted). Shorten `text` if it exceeds 65,536 characters, which matters most for long logs or diffs. Check, too, whether the routine is paused, since that produces the same status.

**Is it 429 `rate_limit_error`? Wait for the reset.** The `Retry-After` header says when the hourly window resets. To find which limit applied, count fires. A routine takes at most 30 an hour, and that figure includes presses of **Run now** in the web UI and one-shot re-arms as well as API calls. An account can make at most 100 API fires an hour over all of its routines.

**Is it 503 `overloaded_error`? Pause briefly and retry.** The service is temporarily overloaded. Handlers copied from Claude Platform code look for 529 on this error type and will miss it, because this endpoint uses 503.

**Is it 500 `api_error`? Back off exponentially.** The server hit an unexpected error. Lengthen the delay after each attempt, and contact support with the request ID if the failure continues.

| Status | Action |
| --- | --- |
| 400 | Correct the header, `text`, or paused state |
| 429 | Wait as `Retry-After` indicates |
| 500 | Exponential backoff, then support |
| 503 | Short delay, then retry |